After you pick a cloud secret manager with `secret_store.type`, a self-hosted Claude Managed Agents server must be told where the secrets live. On Azure (`azure_key_vault`), give the key vault's URL in `secret_store.vault_url` (`CMA_SECRET_STORE__VAULT_URL`). For Google Cloud (`gcp_secret_manager`), supply the project ID in `secret_store.project` (`CMA_SECRET_STORE__PROJECT`). With AWS (`aws_secrets_manager`), name the Region in `secret_store.region` (`CMA_SECRET_STORE__REGION`). None of the three has a default or applies to another manager.

```yaml
secret_store:
  type: azure_key_vault
  prefix: cma-
  vault_url: https://my-vault.vault.azure.net
```